# Team convention: varying effort in our Python services

Our services call the Claude Messages API through the Python SDK. This memo fixes how they change effort inside one conversation.

**Rule 1: use per-message effort.** Do not edit the top-level `output_config` between requests. Doing so can invalidate part or all of the prompt cache, and Claude Fable 5.1 follows such a change less reliably because it tends to match replies that it wrote at the earlier level.

**Rule 2: follow this shape for routine follow-ups.** The feature is in beta, so use the beta client and value. Here `history` ends with the `assistant` turn that delivered a plan:

```python
response = client.beta.messages.create(
    model="claude-opus-5-6",
    max_tokens=4096,
    output_config={"effort": "high"},
    messages=history + [
        {"role": "system", "content": [], "output_config": {"effort": "low"}},
        {"role": "user", "content": "Summarize the plan in one sentence."},
    ],
    betas=["mid-conversation-output-config-2026-07-01"],
)
```

The effort-only `system` message sits between the last `assistant` turn and the new `user` turn, while the top-level value stays at `high`.

**Rule 3: leave thinking available.** Either send no `thinking` field or send `thinking: {"type": "adaptive"}`. Three combinations return a 400 saying that effort cannot change when thinking is disabled: Claude Opus 5 with `{"type": "disabled"}`, Claude Haiku 5.5 with `{"type": "disabled"}`, and Claude Sonnet 5.5 with `{"type": "between_tools"}`. Teammates on the C# and Go SDKs will find the field spelled `Thinking`.

**Rule 4: triage a 400 against the three documented causes.** Check whether the beta header was sent, whether the model supports per-message effort, and whether thinking is off on one of the three models in rule 3.